A support ticket reached Tunde, who maintains an internal repository explorer: a colleague picked a folder, asked a question, and got no answer. The app starts a spare Claude Code process at boot with `prewarm()`, an alpha function of the TypeScript Agent SDK (v0.3.282 or later), and binds it to a session with `claim()`. Tunde had no way to tell whether the question ever ran.

The spare's `claimed` promise reports a failed claim, so attaching `.catch()` to it exposes the error:

```typescript
spare.claimed.catch((error: Error) => {
  console.error("Claim failed:", error.message);
});
```

The message text decides the next step. Unless it starts with `"option_not_applied"`, the prompt didn't run, and the app should start that session with `query()` instead. Tunde adds a check on the start of `error.message` and falls back to `query()` for every other message.